# Briefing: Guardrails in the /product-legal:customize Skill

**Subject.** `/product-legal:customize` edits the product counsel profile used by the product-legal plugin in Anthropic's claude-for-legal repository. Three of its guardrails limit what an edit may take away or contradict.

**No deletions.** The skill tells Claude never to delete a section of the profile. A user may ask to "remove" one of the categories that launches are reviewed against. Claude's instructed response is to offer the label `[Not in scope — route elsewhere]` and to name whichever plugin or team picks up that category.

**Contradictions get flagged.** Some edits would leave the profile inconsistent with itself, and the skill has Claude flag the tension. It gives two examples. In the first, scrutiny of AI-feature claims is switched on while no AI policy commitments have been set in `/ai-governance-legal`. In the second, the profile pairs a "fast SLA" with "every launch requires GC sign-off".

**Safeguards stay in place.** The skill uses the term guardrail degradation for changes that weaken protective markers, and tells Claude to flag it. It calls three items load-bearing and says not to remove them:

- the `[review]` flag
- source attribution tags
- `[verify]` tags on cited regulations

One further warning concerns marketing work. According to the skill, the substantiation requirement on claims is the thing `/marketing-claims-review` exists for, and weakening that requirement defeats the skill.